**Q: Once I start a voice conversation with Claude, I'm locked into that model until I hang up and start over, correct?**

No. Since Anthropic's July 23, 2026 update, you can change models in the middle of a voice mode conversation in the Claude apps by using the model picker. Whichever model you select, voice mode uses the fastest version of it so that the conversation runs smoothly. Voice mode runs on Claude Opus, Claude Sonnet and Claude Haiku, but access depends on your plan: the Free plan includes Claude Haiku, and paid plans can access expanded models.